A biotech lab's release tool waits for a "scan finished" event before rolling out a plugin version. Occasionally it waits forever, and it cannot match the events it does get to versions.

On the Compliance API Activity Feed for Claude Enterprise, `claude_plugin_security_scan_completed` fires when a content scan ends with `status: completed`. It fires whatever the `assessment` is, so receiving it does not mean the version passed. A scan that ends `errored` produces no event, which explains the endless wait.

The matching fails because the event's `plugin_version` is not a version ID, and no field of a plugin version corresponds to it. The tool can instead read the version's `content_scan` through the Plugins API with `GET /v1/organizations/plugins/{plugin_id}/versions/{version}`, using the version it is tracking.